**Q: Someone said every single MCP SEP now needs conformance tests. Is that true?**

It's narrower than that. The requirement in SEP-2484 (created 2026-03-27) reaches only those Model Context Protocol proposals that are on the Standards Track and that either introduce or modify observable protocol behavior. "Observable" means that a conformant peer can detect the behavior, for instance by inspecting the messages exchanged or by noticing transport or process side effects. Both conditions matter: the proposal has to be Standards Track, and its change has to be detectable this way. A Standards Track SEP that has no observable behavior falls outside the rule, and so do Process and Informational SEPs.